Call-center training software includes a role-play agent that used to pass scoring to helpers. Scoring now happens elsewhere, and the team wants the entire delegation setup removed. Omitting it from their update request changed nothing.

That result follows from Claude Managed Agents (beta) preserving fields that an update omits. The delegation setup is the agent's `multiagent` block, and removing all of it takes an explicit `"multiagent": null` in the update. Each SDK spells it in its own way:

| SDK | Clearing value |
| --- | --- |
| Python | `multiagent=None` |
| TypeScript | `multiagent: null` |
| Ruby | `multiagent: nil` |
| C# | `Multiagent = null` |

In Python, the full call is:

```python
updated_agent = client.beta.agents.update(agent.id, multiagent=None)
```

Placement matters. A `null` on one setting inside the block only resets that setting to its default, and for `workflows` that turns dynamic workflows on.